`type: "inline"` is the `jwks` shape that supplies a Claude API federation issuer's signing keys directly, with no network fetch. The object's `keys` field is an array of inline JSON Web Key (JWK) objects and needs at least one entry. In this call to the beta Create Federation Issuer endpoint, `$JWK` holds one JWK object, `$ISSUER_URL` holds the `iss` value and `$ACCESS_TOKEN` holds an `org:admin` OAuth token.

```bash
curl https://api.anthropic.com/v1/organizations/federation_issuers \
    -H 'Content-Type: application/json' \
    -H "Authorization: Bearer $ACCESS_TOKEN" \
    -d "{\"issuer_url\": \"$ISSUER_URL\", \"name\": \"static-keys\",
         \"jwks\": {\"type\": \"inline\", \"keys\": [$JWK]}}"
```